**Unlisted organizations in `claude -p`, the Agent SDK, and VS Code**

`allowedAdminConsoleOrgUUIDs` is a list of organization IDs in a computer's managed settings, and Claude Code 2.1.337 and later limit the server-managed settings of organizations outside it. In `claude -p`, the Agent SDK, and the VS Code extension, only the restrictions in those settings apply. Their hooks, environment variables, helpers, plugins, and allow rules don't. In addition, no session of any kind loads the MCP servers that those settings define. Versions before 2.1.337 apply the settings without these limits.